**Is Claude Fable 5.2 a straight upgrade over Claude Fable 5.1 for research agents?**

A newer version should score at least as well, so I was about to switch without testing. Any reason to hold off?

Test it on your own tasks first. On DeepResearch Bench II, a rubric-graded research benchmark, Anthropic found Claude Fable 5.2 cheaper than Claude Fable 5.1 at all three effort levels, and lower-scoring at all three:

| Effort | Cost vs. Claude Fable 5.1 | Score vs. Claude Fable 5.1 |
| --- | --- | --- |
| `low` | 61% less | 5.8 points lower |
| `medium` | 54% less | 7.0 points lower |
| `high` | 20% less | 4.7 points lower |

None of the three 95% intervals reaches zero. Both columns come from the 44 tasks every setting answered and the judge fully graded, with Claude Fable 5.2 measured on the Messages API before release.